**Short keyword prompts get vague results**

Marta builds websites for small restaurants, and on her first day with Claude Code she types clipped, search-style phrases such as "dark mode header." She assumes the tool expects some special command syntax that she hasn't learned yet.

Claude Code takes prompts in ordinary language, the same way any AI assistant does, and the advice is to be as descriptive as possible. Marta can write full sentences that say what she wants, where it belongs, and what it should be based on. A descriptive version of her request reads:

```
My app needs a dark mode implemented across the entire app. Can you create a toggle switch on the header that allows a user to toggle between light mode and dark mode? I need you to find a good contrast color that works based on my existing light theme.
```